Code Review, the Claude Code feature that reviews pull requests, is set up by an admin in three steps. The admin enables Code Review in the Claude Code settings, installs the GitHub App, and selects the repositories on which reviews should run. Anthropic gave these instructions when it made the feature generally available for Team and Enterprise plans on October 15, 2026.